Why would `www.example.com` stay blocked after `example.com` was allowed in a Claude Managed Agents environment? Bare hostnames match one exact host and nothing beneath it. The wildcard form has the reverse gap: `*.example.com` covers all subdomains and misses the parent domain. An agent that needs the parent and its subdomains therefore needs both patterns:

```json
{
  "networking": {
    "type": "limited",
    "allowed_hosts": ["example.com", "*.example.com"]
  }
}
```

These matching rules belong to `allowed_hosts`, the host list of the deny-by-default `limited` policy.